Thandiwe runs reporting for a regional furniture retailer. In one week she has to fix a formula, work out why a dashboard is stale, and answer the marketing team about campaign numbers, all in Power BI. She wants one add-on for Claude that covers that spread of work.

Power BI Skills - Automations.app is a plugin in the Claude marketplace that fits this need. Its listing describes it as "Agent Skills for Power BI semantic models, DAX, Power Query, refresh, security, report design, performance, governance, and marketing analytics." Her formula falls under DAX, the stale dashboard under refresh, and the campaign numbers under marketing analytics. To get the plugin, Thandiwe opens its listing at claude.com/marketplace/plugins/power-bi-skills-automations-app and uses the "Add to Claude" link, which opens in a new tab.